"Paused," "No pooled budget" and an amount of $0 do different things to a pooled group budget, the shared monthly amount available in beta on Claude Enterprise plans. All are reached through "Edit limits" in the group's row menu. "Paused" keeps the amount but doesn't enforce it until "Set amount" is selected again. "No pooled budget" removes the pool. An amount of $0 freezes the group, so members can no longer spend from that pooled budget. Removing the group's spend limit also removes its pooled budget.